**Which MCP library do Anthropic's helpers expect in PHP? There are a few around and I don't want to pick wrong. Same question for Ruby, since a teammate is prototyping there.**

In both languages, Anthropic's client-side MCP helpers use the official Model Context Protocol library. These helpers convert MCP types into Claude API types when you manage your own MCP client connection.

For PHP, that library is the MCP PHP SDK, published as `mcp/sdk`. One Composer command installs it together with the Anthropic SDK and Guzzle 7:

```bash
composer require "anthropic-ai/sdk" "guzzlehttp/guzzle:^7" "mcp/sdk"
```

For Ruby, it is the `mcp` gem, added with the `anthropic` gem through Bundler:

```bash
bundle add anthropic mcp
```